**`unreadable` versus `not_checked`: cause of a missing label (Inference hooks)**

`unreadable` and `not_checked` both report, as values of `sensitivity_labels.type`, that no Microsoft Purview label was obtained for an upload. They appear in the file frame that Inference hooks (Claude Enterprise; file checks in beta) sends to an AI security server. `unreadable` applies when the file can hold a label but something in the file prevented reading one; its `reason` is `encrypted`, `legacy_binary`, `damaged`, `too_large`, or `null`. `not_checked` applies when Anthropic didn't read the labels or the read didn't finish; its `reason` is `time_limit`, `failed`, `not_supported`, or `null`.